Debug logs from the Anthropic Terraform provider (`anthropics/anthropic`), switched on with `TF_LOG_PROVIDER=DEBUG`, record API requests and responses with two categories of values removed. The first is the provider's own credentials. The second is every field that the schema marks as sensitive. Anything outside those categories is not guaranteed to be hidden: a secret placed in a different field, or repeated in an error message, can remain readable in the log. Check the log for such values before sharing it.